# How to Pick and Install a Language Server Plugin for Claude Code

These steps follow the plugins reference of claude-automation-recommender, a skill in the claude-code-setup plugin from anthropics/claude-plugins-official.

**Step 1: Find your language.** The reference lists eleven official language server (LSP) plugins.

| Language | Plugin |
|---|---|
| TypeScript/JavaScript | typescript-lsp |
| Python | pyright-lsp |
| Go | gopls-lsp |
| Rust | rust-analyzer-lsp |
| C/C++ | clangd-lsp |
| Java | jdtls-lsp |
| Kotlin | kotlin-lsp |
| Swift | swift-lsp |
| C# | csharp-lsp |
| PHP | php-lsp |
| Lua | lua-lsp |

Three of them also appear in the skill's quick reference, a table that maps a codebase signal to a plugin. A TypeScript project points to typescript-lsp, a Python project to pyright-lsp, and a Go project to gopls-lsp.

**Step 2: See what is already installed.** The list command shows your installed plugins.

```bash
/plugin list
```

**Step 3: View the details.** `/plugin info <plugin-name>` shows a plugin's details. For a Python project:

```bash
/plugin info pyright-lsp
```

**Step 4: Install it.** `/plugin install <plugin-name>` performs the installation.

```bash
/plugin install pyright-lsp
```

**Step 5: Check the frontend framework.** The quick reference treats a framework as a signal separate from the language. For a codebase that uses React, Vue or Angular, the skill recommends frontend-design, the official plugin for UI development, which is described as producing production-grade UI that avoids generic aesthetics. It installs with the same command:

```bash
/plugin install frontend-design
```